A factory-monitoring vendor renders a report of what Claude can call from Slack. One row shows blank cells for ports and HTTP methods, and a reviewer concludes that the row matches no traffic.

That reading is probably backwards. In the Claude Tag Activity Feed events `ccr_agent_proxy_rule_created` and `ccr_agent_proxy_rule_updated`, the `ports` and `methods` fields hold a domain entry's ports and methods. `ports` is empty if the entry matches all ports, and `methods` is empty if it matches all methods, so the report should print "all" in those cells.

One exception needs handling. If the organization uses a customer-managed encryption key or couldn't be checked for one, fields such as `methods` and `hosts` are empty whatever the change was, so a blank there doesn't establish that everything matches. The Claude Tag API is in beta and available only to Claude Enterprise organizations.